Every quarter, Priya plans which help articles her team will write next. She suspects that customers are posting questions in the company's forum that nobody answers, and that some topics have no coverage at all. She also needs to tell her director whether participation is rising or falling.

The Gainsight Community MCP addresses all three needs, according to its Claude marketplace listing, where it appears as the plugin Gainsight (Customer Communities). It connects a Gainsight Customer Community to Claude. The listing says users can "surface unanswered questions, identify content gaps, and pull engagement trends through natural language."

For Priya, unanswered questions are the posts still waiting for a reply, content gaps are the subjects her articles have yet to cover, and engagement trends are what her director asked about. She would put each request to Claude in ordinary sentences.